Recovering from a failed join in the Zoom Video SDK for Web depends on why it failed, so the Zoom plugin's example catches errors thrown by `client.join(topic, signature, userName, password)` and picks one of three responses. It regenerates the signature and retries when the reason includes 'signature'. It displays "Waiting for host..." and polls when the reason includes 'Session'. It guides the user to enable permissions when the reason includes 'Permission'. The text being tested is the caught error's `reason` property:

```javascript
if (error.reason?.includes('Session')) {
  // Show "Waiting for host..." and poll
}
```